**Server-side shortening of `name` and `description`**

`name` on a workflow run or on one of its phases is shortened by the Claude Managed Agents server (beta) to 64 characters. `description` gets the same treatment at 256 characters. A workflow run is the execution of a program that an agent writes, and phases are its stages, such as "Read the contracts". The C# and Go SDKs spell the two fields `Name` and `Description`.